`client.Beta.MemoryStores.MemoryVersions.Redact` is a beta method in the Anthropic Go SDK that redacts one memory version in a memory store. Its arguments are a context, the `memoryVersionID` string and an `anthropic.BetaMemoryStoreMemoryVersionRedactParams` value. The method sends POST /v1/memory_stores/{memory_store_id}/memory_versions/{memory_version_id}/redact and returns `*anthropic.BetaManagedAgentsMemoryVersion` together with an `error`.

```go
client.Beta.MemoryStores.MemoryVersions.Redact(ctx context.Context, memoryVersionID string, params anthropic.BetaMemoryStoreMemoryVersionRedactParams) (*anthropic.BetaManagedAgentsMemoryVersion, error)
```